Three fields that appear when you read a Claude API user profile have no place in the request that creates it, because Anthropic determines their values. One describes where the end customer stands in Anthropic programs that the API reports, such as the Cyber Verification Program; request attribution doesn't use it, and its name is `programs`. The other two describe open restrictions or bans on the profile and are called `enforcement_status` and `enforcement_actions`.